**A colleague told me that Anthropic's unit-economics skill looks at customer concentration and contract terms as well as the ARR bridge. Is she right?**

She is. The unit-economics skill in the private-equity plugin of anthropics/financial-services lists four revenue quality metrics besides the bridge from beginning to ending ARR (annual recurring revenue). ARR by cohort is a vintage analysis of how each annual cohort retains and grows. Revenue concentration shows the top 10, 20 and 50 customers as a percentage of total revenue. Revenue by type separates recurring, non-recurring and professional services revenue. Contract structure covers the distribution of ACV (annual contract value), the percentage of multi-year contracts and the auto-renewal percentage.